**`gateway_api_format: anthropic` and provider detection in Claude for M365**

On an LLM gateway that uses the following setting, the Claude Office add-in works out where requests are routed by reading the `id` in the gateway's response:

```yaml
gateway_api_format: anthropic
```

The gateway must therefore pass the provider's response ID through unchanged. The detected destination matters because web search is offered on gateways detected as routing to Vertex AI, Microsoft Foundry or the Anthropic API, and code execution on those detected as routing to Foundry or the Anthropic API, where the provider allows it.